Fetching a file from the Claude API in C# does not produce a deserialized object. Content such as non-JSON data is not always something to parse, so the Anthropic C# SDK covers it with binary-response methods, whose return type is `HttpResponse`. For files, you set `FileID` on a `FileDownloadParams` from `Anthropic.Models.Files` and pass it to `client.Files.Download`, where `client` is an `AnthropicClient`.

```csharp
using System;
using Anthropic.Models.Files;

FileDownloadParams parameters = new() { FileID = "file_id" };

var response = await client.Files.Download(parameters);

Console.WriteLine(response);
```